Sending an end customer an enrollment link discloses two things about your side after they log in to Anthropic's Verification Portal: what your Anthropic organization is called and the ID of their Claude Platform user profile. Next to these, they see their own organization and when the invitation expires. They can accept by selecting **Link profile**, or enter the portal unlinked with **Skip for now**. All of this is on a card titled **Link your partner profile**.